**`CLAUDE_CODE_DISABLE_CFC_PROMPT`**

`CLAUDE_CODE_DISABLE_CFC_PROMPT` is a Claude Code environment variable for hosts that embed Claude Code and supply their own browser guidance. With a value of `1`, the Claude in Chrome browser tools stay available, while the Chrome section of the system prompt and the `/claude-in-chrome` bundled skill are omitted. The variable requires Claude Code v2.1.257 or later. In VS Code, the extension at v2.1.314 or later also leaves the Claude in Chrome instructions out of a session's messages when the variable is set.

```bash
export CLAUDE_CODE_DISABLE_CFC_PROMPT="1"
claude
```